A .NET developer builds on a Windows workstation in the office and reaches it from her laptop at home. She wants to hand Claude a slow test-fixing job on that workstation and then disconnect for the evening, but she isn't sure the job will survive.

An SSH session in Claude Desktop runs Claude Code on the workstation, and the answer depends on the SSH server installed there. With Microsoft's OpenSSH Server 9.5 on a Windows remote machine, the task keeps running when the connection closes. With any other version, or a different SSH server, she keeps Desktop connected while the task runs, unless she knows that this server lets a program outlive the connection that started it. She checks which server and version the workstation has before closing the laptop. A restart of the workstation stops the task either way.